**Q: There's a checkbox about "Linked Identity Terms" in the OAuth app form. What am I agreeing to, and is it me personally?**

The Linked Identity Terms are the terms for signing in with Claude, which is currently in beta. You can read them at https://www.anthropic.com/legal/linked-identity-terms.

Selecting the checkbox accepts them on behalf of your organization, the Claude Console organization in which you're creating the OAuth app. Acceptance is part of app creation: you fill in the app name, what the app can do, the authentication mode and the redirect URI, then select the checkbox, then finish the form. Since creating the app requires the Admin role, an Admin of the organization is the one who accepts.